Audit logging for Claude Models on Google Cloud (Anthropic managed) has two types, Data Access and Admin Activity. A route is logged as Data Access unless another type is stated for it, and no exception is stated for the Messages, message batches, models, files, or skills routes. Requests such as `POST /v1/messages/batches` and `GET /v1/skills` therefore belong to Data Access. Those logs have to be turned on.